The success screen of a translation-management product reads "Billing is active" as soon as a publisher approves the app. One publisher then finds its first jobs refused and complains that the screen was wrong.

With Linked billing, a Claude Platform OAuth beta feature, the code exchange (the back end trading the authorization code for a connection ID and tokens) establishes only that a connection exists. A customer's organization can link before Anthropic is able to bill it, for example before it has billing set up. The message after the exchange should therefore say that the customer is linked, with wording like "Your Claude organization is linked," and make no claim about billing being active.

If requests are later refused with `user_profile_not_billable`, one possible cause is that the publisher's organization can't be billed yet.